Claude Cowork is used at Blank Metal, an AI-native engineering firm, to generate proposals and statements of work (SOWs). Chief Revenue Officer Elli Rader told Anthropic that what used to be a multi-hour drafting process is now a structured first draft in minutes. She named two further uses around sales calls. Competitive research on prospects gets pulled together beforehand so the team walks in prepared, and afterward a meeting processor skill analyzes the conversation.